The employment-legal plugin in Anthropic's Claude for Legal starts with `/employment-legal:cold-start-interview`, which learns jurisdictions and escalation rules. `/employment-legal:wage-hour-qa` gives jurisdiction-aware Q&A on wage/hour and employment matters. `/employment-legal:hiring-review` reviews offer letters and restrictive covenants. `/employment-legal:termination-review` reviews terminations and detects high-risk flags. `/employment-legal:worker-classification` classifies a proposed engagement against the state test. Their outputs are drafts for attorney review, not legal conclusions.